An organization on a Claude Team or Enterprise plan may want its members not to hold spoken conversations with Claude. One change by an Owner or Primary Owner accomplishes that, and it removes Claude Code voice calls at the same time. It leaves two speech features untouched: dictation (speech converted to text for prompts) and read aloud. The control for switching off voice mode sits under Organization settings > Capabilities.